**Old details disappearing across an organization**

Grace, an IT administrator, hears from a colleague that Claude has forgotten long-standing details about his role, although he paused memory and deleted nothing. Their organization recently set a custom data retention period.

If that period covers chats, it also applies to Claude's memory while the new unified Claude experience is on for the organization. A memory entry that hasn't been updated for longer than the period is deleted, and parts of an entry can be removed while the rest stays. This includes entries saved before the period was set, and it still applies while a person's memory is paused, which matches her colleague's case.

Project memory is the exception: it is deleted when the project is deleted. As with chats, Anthropic may retain content flagged by its trust and safety systems or as required by law.